**Q: I'm writing my first Claude Code plugin. Do I have to tell users to configure it by hand after installing, or can sensible defaults come with it?**

Defaults can travel with the plugin. Claude Code 2.1.49, released February 19, 2026, allowed plugins to ship a file for default configuration, named:

```
settings.json
```

Include that file with your plugin and put the default configuration in it, so the defaults are delivered together with the plugin. Because this support began in version 2.1.49, people on an older Claude Code build predate it. They can see which version they have installed by running `claude --version`.